**A missing file or misspelled key in the Claude Desktop SSH time limit**

Setting a shorter unattended limit for Claude Code engines on a Linux SSH host depends on one file, `/etc/claude-desktop-ssh/settings.json`, and one key inside it, `unattendedLimitMinutes`. Confirm that the file is present and that the key's spelling is exact whenever a device's `remote-server.log` ends its entries about the file with `No unattended limit is set`. Skip such a line if it was logged before you wrote the file. Each connecting device needs Claude Desktop 6.6395.0 or later.